**What gets shut down first in a Kubernetes redeploy, servers or sandboxes?**

*Going back to an older self-hosted Claude Managed Agents release. What's the stop order?*

The sandbox side goes first. Stop the dispatcher, the component that manages sandboxes, and delete the sandbox pods. Repeat this for every environment, substituting its namespace after `-n`:

```bash
kubectl -n cma scale deployment cma-dispatcher --replicas=0
kubectl -n cma wait --for=delete pod -l anthropic.com/role=dispatcher \
  --field-selector=status.phase=Running --timeout=2m
kubectl -n cma delete pod -l anthropic.com/role=sandbox
```

Servers come next. Here `$server` holds the name of your server's Deployment:

```bash
kubectl -n cma-server scale deployment/$server --replicas=0
kubectl -n cma-server wait --for=delete pod -l anthropic.com/role=server --timeout=90s
```

With both stopped, you can deploy the old release's charts.